Before wiring up an eval for her Claude-powered résumé rewriter, a developer wants a filled-in example of what to log for each graded answer, since her draft records only an id and a score.

Claude Platform's hill-climbing workflow (`/claude-api hillclimb`) improves an app over rounds against a fixed eval, and each round stores its outcomes in `results.jsonl`. The report generator reads the field names as an exact contract. A complete row, for one case and one rep (one repeated run of the case), looks like this:

```json
{ "prompt_id": "case_17", "rep": 0, "prompt": "...full prompt text...",
  "tags": ["topic-a", "hard"],
  "grade": {"pass": 1, "quality": 7.2, "verbosity": 3.0},
  "explanation": {"quality": "Cites two sources; balanced."},
  "model": "claude-opus-5-6",
  "latency_s": 12.4,
  "tool_calls": 2, "web_searches": 1,
  "usage": {"input_tokens": 1200, "output_tokens": 480} }
```

It is spread over several lines here for reading; in the file, each object takes one line. The row identifies the case, carries the grades and judge reasoning, and records performance and token usage. The `model` value is taken from the response.